**I'm sketching the architecture for self-hosted Claude Managed Agents. What are the components, and who talks to whom?**

One deployment is made of one or more servers, the database they use, and your sandboxes, the isolated workspaces where the agent's tools run.

Three flows stay inside your network:

* Your applications call the server over the Managed Agents API.
* Your workers, the programs that run the agent's shell and file tools, poll the server for work.
* The server writes its data to the database.

Model calls go from the server to the inference provider that you configure. That provider is the Claude API unless you set a different one. For tool work, note the direction: the workers poll the server.